**Session listing defaults in Claude Desktop**

Session listing, where Claude reports on your other sessions in the Claude Desktop Code tab, has three rules to know. The session you're asking from never appears in the list. By default, Claude sees the 20 most recently active sessions. Archived sessions are skipped unless you ask for them.